**What's the `edgartools-sec-data` skill for?**

It teaches an agent how to pull data from EDGAR, the SEC's filing system, using the `edgartools` Python package. The skill lives at research-desk/skills/edgartools/SKILL.md in Anthropic's anthropics/cwc-workshops repository. It covers company lookup, filings, XBRL financial statements, and individual filing sections such as the Item 1A risk factors. Its description says to use it whenever a task involves SEC filings, 10-K or 10-Q data, or company financials.

The skill also sets a working method: the package is preinstalled in the agent's environment, and the agent should work in Python, either with a script or with `python -c`, instead of fetching sec.gov pages by hand.